**Q: Hey, so I know Claude's output can get chopped off for length. How do I tell whether it was my own setting or the model's capacity that did it?**

The `stop_reason` field of the Messages API response separates the two. A value of `max_tokens` points at your setting: the output reached the `max_tokens` limit in your request. Either raise that limit or continue the response. A value of `model_context_window_exceeded` points at the model: the response filled the model's context window, and you should treat what came back as truncated.

```python
if response.stop_reason == "max_tokens":
    print("Reached the request's max_tokens limit")
elif response.stop_reason == "model_context_window_exceeded":
    print("Context window full; output is truncated")
```

The snippet uses the Python SDK. Requests that enable Resumable Messages, a beta feature that spreads one turn over several requests, follow that feature's own steps for both values.